Ingrid runs automation for a research lab whose Model Context Protocol (MCP) server offers a long catalogue of instrument tools. Her script asks for the list once, and some tools she knows exist never show up in its output.

She should look for `nextCursor` in the `ListToolsResult`, the result of a `tools/list` request in the MCP 2026-07-28 schema. This optional string is a token representing the pagination position after the last returned result:

```json
"nextCursor": "next-page-cursor"
```

When the field is present, more results may be available, so her script cannot assume the first reply is the full catalogue. Presence signals a possibility and does not promise further tools. The token is also opaque, which means Ingrid should not read a page number or an offset out of its text.